AWS IAM is the access control system for Claude Platform on AWS. Each route of the API corresponds to an IAM action, and all of those actions live under the service prefix `aws-external-anthropic`. A fully qualified action name joins the prefix and the action with a colon, as in `aws-external-anthropic:CreateInference`. The service defines `workspace` as its resource type.